**Checking why a long-thinking turn failed behind the gateway**

Before raising `CLAUDE_STREAM_IDLE_TIMEOUT_MS` in a Claude apps gateway policy, an operator can verify that an idle stream is what ended the turn. The evidence is the line `Error streaming, falling back to non-streaming mode: Stream idle timeout - no chunks received` in a Claude Code debug file. To obtain that file, a developer triggers the long-thinking failure again in a session started as follows, and `claude-debug.txt` is then searched for the line:

```bash
claude --debug-file ./claude-debug.txt
```